Signing up for services, coordinating with people and exchanging messages with other agents are the three activities that a Claude marketplace listing says become possible once an AI agent can use email as both a way to communicate and a form of identity. The listing calls email a first-class channel for agents in this sense, and the product making that claim is AgentMail, a connector that gives agents their own inboxes.